Which proxy is relevant to a Claude Code session depends on where its environment is hosted. For Anthropic-hosted environments, Anthropic runs the proxy, and its name is simply Agent Proxy. For sessions on your own runners in a self-hosted environment, you deploy a proxy in your network, and that one is called the self-hosted Agent Proxy (public beta). Despite the similar names, the second is separate from the first.